The Zoom plugin's SDK logs reference, in Anthropic's knowledge-work-plugins repository, lists a default log location for each of five native platforms. On iOS, Zoom SDK logs go to the app's Documents directory, and on Android to the app's files directory. Windows uses `%APPDATA%\ZoomSDK\`, macOS uses `~/Library/Logs/ZoomSDK/`, and Linux writes to the working directory.